A plugins request in the Claude Tag API (beta, for Claude Enterprise organizations only) replaces a Bundle's entire plugin list. That matters when a request that added many plugins fails with `503`, because the remedy is to split it into several smaller requests. Each of those requests has to carry the current list plus a few more plugins. A request holding only the new batch would become the whole list, replacing the plugins that were there before.